Mei, a product designer, has sketched how she wants conversations to look in the Claude Desktop app's Code tab: different treatments for her prompts, Claude's answers, section titles, and the rows where Claude reads a file.

A Claude Code mod, a plugin that passes a `style` object to `$.theme.set`, addresses each part by one of five keys:

- `Text`: the words of her messages and Claude's replies, where `UserMessage` or `AssistantMessage` doesn't set the same property
- `Heading`: headings in Claude's replies, which otherwise use the reply's font
- `UserMessage`: her messages
- `AssistantMessage`: each block of text in Claude's replies
- `ToolUse`: a tool call's row

Message styles require Claude Code v2.1.329 or later in the Code tab. The terminal, the VS Code extension, and the mobile app display messages without them.